**Q: What exactly is a Cowork plugin? And if I add one there, do I need to add it again for Claude Code?**

A plugin is a single package that bundles skills, connectors, and sub-agents. Its purpose is to customize how Claude works for your role, your team, and your company, so those components arrive together.

You don't need to add it twice. When you add a plugin, it's saved to your Claude account, and it then works in chat and in Claude Code as well as in Claude Cowork. The name "Cowork plugin" can suggest it's confined to Cowork, but it follows the account. Cowork itself is available on paid plans: Pro, Max, Ultra, Team, and Enterprise.